**Isn't setting `served_version_id` to the version that's already live a no-op?**

Far from it. In the Claude Enterprise Plugins API, this request pins the plugin (fixes it to a chosen version) even when that version is already served:

```
POST /v1/organizations/plugins/{plugin_id}
{"served_version_id": "<the version's ID>"}
```

The pin now counts as set through the API, however any previous pin was made. From then on your uploads are stored but not served. There's no unpinning, so each future build that members should get needs an explicit promotion.

When setting up a release pipeline, look at the version's scan result first. Pin if `content_scan` is `null` (never scanned) or `completed` with `pass` or `warn`. Any other result has to be dealt with before you continue.